One question settles how a Claude Code deep link should pick its working directory: does every person who clicks keep the project at an identical absolute path? On a standardized VM image or devcontainer the answer is yes, so put the path in `cwd`. If teammates share the `claude-cli://` link but clone wherever they like, put the GitHub `owner/name` slug in `repo`.